**Q: I wrote a bunch of custom commands for Claude Code a while back, all in `.claude/commands/`. Now everything I read talks about skills. Do I have to throw my files out and start over?**

Keep them. Skills is the current name for what Claude Code used to call custom commands, and files in `.claude/commands/` still work. The rename doesn't break the ones you already wrote. What changes for you is vocabulary: "custom commands" survives in older docs, blog posts and community content, while the Claude Code docs use "skills." When you want to look up how the feature works today, search the docs for skills instead of custom commands.